`Run /reload-plugins to apply.` is a line that can end the install summary in Claude Code's `/plugin` panel in place of `Plugin is now active.` The notice `Plugins changed. Run /reload-plugins to activate.` can appear with it. The panel closes and Claude Code runs `/reload-plugins` for you, or queues it until the response that is streaming finishes. Read the reload's output: `Reloaded:` with counts of plugins, skills, agents, hooks, and servers means the plugin is now active. Before v2.1.268, you had to run the reload yourself.